**Q: So I'm wiring up the mic and camera buttons for a Zoom Video SDK call in React, and I can't tell when to offer "join audio" versus "mute". What does the Zoom plugin's sample do?**

The Zoom plugin's complete `@zoom/videosdk-react` example decides based on `isCapturingAudio` from the `useAudioState()` hook. When it is false, the control is a "Join Audio" button that calls `toggleCapture`. Otherwise the control is a Mute/Unmute button that calls `toggleMute`, and `isAudioMuted` picks its label. The camera button calls `toggleVideo()` from `useVideoState()`, with `isVideoOn` choosing the text.

```tsx
{!isCapturingAudio ? (
  <button onClick={toggleCapture}>Join Audio</button>
) : (
  <button onClick={toggleMute}>
    {isAudioMuted ? '🔇 Unmute' : '🔊 Mute'}
  </button>
)}

<button onClick={() => toggleVideo()}>
  {isVideoOn ? '📹 Stop Video' : '📷 Start Video'}
</button>
```